**Measuring how long an agent has said nothing**

Before prompting an agent to report in, an application needs a signal that it has gone quiet. A count supplies one: track the tool-calling steps in which Claude Fable 5.1, Claude Opus 5.6 or another supported model wrote no progress update, the brief between-call note offered in beta on Claude Platform. Such steps are more likely at higher effort and in long tool chains. Counting them is the detection method of Anthropic's example "Reminding a quiet agent to send progress updates".